**When I save a Managed Agents session's files locally in Java, `entry.filename()` looks like the obvious name to use. Any reason not to?**

Yes: your code did not pick that name. For Claude Managed Agents session files, `entry.filename()` was chosen by the agent or by whoever uploaded the file, so name the local copy by `entry.id()` instead. A directory per session keeps the downloads grouped, and `Files.createDirectories` makes one. With the Anthropic Java SDK, where `entry` comes from the beta session-scoped file list:

```java
var outDir = Files.createDirectories(Path.of("session_files", session.id()));
try (var download = client.files().download(entry.id())) {
    Files.copy(download.body(), outDir.resolve(entry.id()), StandardCopyOption.REPLACE_EXISTING);
}
System.out.println(entry.id() + " " + entry.filename());
```

Printing the ID beside the filename, as the last line does, shows which saved file matches which original name.